**Q: Major, minor, patch for a distributed slash command: which changes go where, and what do I owe users at each level?**

The version strategy in the marketplace-considerations reference of the plugin-dev plugin's command-development skill defines three levels for Claude Code commands. A major version (X.0.0) carries breaking changes; you document all of them, provide a migration guide and support the old version briefly. A minor version (x.Y.0) adds new features that stay backward compatible, and it comes with an announcement of those features and updated examples. A patch (x.y.Z) contains bug fixes with no user-facing changes, the changelog gets updated, and security fixes are prioritized. By these rules a breaking change to argument order belongs in a major release, while a new backward-compatible flag fits a minor one.